At a theater company, the developer of a stage-management assistant on Claude Fable 5.1 must file every write-up in a house wiki template with its own headings and tone. He worries that it clashes with the report for his preserved-thinking migration, the work of finding history edits that invalidate Claude's earlier thinking blocks.

Little can clash, because the report skeleton fixes just two things: the order of sections and the required table columns. The order is scope and assumptions, baseline, causes found, changes, causes measured and decided, reasoning lost by routing, production setting with CI replay and alert, and next step or approvals needed. The causes table keeps `Pattern | Site (file:line) | Traffic class | Deliberate? | Conversations affected | First-break turn | Reasoning lost (turns)`. Everything else about the format is flexible and can follow the wiki's style.